Priya builds an online tutoring app on the Zoom Video SDK, and she wants each recorded lesson to land in storage her company already owns, without writing a job that fetches files from Zoom afterward.

The feature that fits is BYOS, short for Bring Your Own Storage. It is a Zoom Video SDK feature that saves cloud recordings directly to the customer's Amazon S3 bucket, so no downloading is required. Zoom uploads the files, such as .mp4, .m4a and .txt, straight from the session to the bucket, authenticating with either an IAM role or an access key.

BYOS is described in a use-case guide of the Zoom plugin for Claude, which lives in the partner-built folder of the anthropics/knowledge-work-plugins GitHub repository. Zoom's official documentation is at https://developers.zoom.us/docs/build/storage/.